The team behind a chemistry tutoring site shows students one generic error message every time Claude declines a question. Support staff cannot tell one kind of declined request from another, and the developers want handling that reflects the kind.

Claude Platform gives them a refusal category to work with. A refusal has a category, and each value of it covers a particular scope. The "Refusal categories" page in the "Refusals and fallback reference" explains three things for each value: what it covers, which models return it, and how to handle it. Because values are tied to particular models, the team checks which ones the model behind their tutor returns. They then follow the documented handling for each of those values in place of the single catch-all message.